After a July 2026 update, a help desk technician got several tickets at once: add-ons that designers had installed in Claude Desktop from `.mcpb` and `.dxt` files had stopped loading. Nobody had touched the managed configuration.

An unchanged configuration was the cause. Those files are Desktop Extensions, controlled by the managed key `isDesktopExtensionEnabled`. In Claude Desktop v1.19367.0 (2026-07-07), its default changed from `true` to `false`, so Desktop Extensions no longer loaded unless they were explicitly enabled. Organizations that had never set the key and relied on the old default lost their extensions when they reached that release.

The fix belongs to the administrator: set `isDesktopExtensionEnabled` to `true` in the deployment's managed configuration, for example through the plist or registry pushed by device management.